**Q: Does `ant` have tab completion? And are the quotes I've seen around the command actually needed, or can I drop them?**

The Anthropic CLI (`ant`), which exposes Claude API resources as shell subcommands, provides completion for four shells. The form is `ant '@completion' {zsh|bash|fish|pwsh}`, where you choose one shell name. For PowerShell, that is:

```sh
ant '@completion' pwsh
```

Keep the quotes around `@completion`. Without them, PowerShell treats `@completion` as a variable and drops it, so `ant` never receives that argument. For the other shells, replace `pwsh` with `zsh`, `bash` or `fish` and leave the quoted part as it is.